**Q: My company just gave me Claude Enterprise and I freeze at the model picker. If I choose wrong, do I have to start the conversation over?**

No. You can change models partway through a conversation, so if you find you need more depth, switch then. When you're unsure at the start, go with your organization's default model.

Which model that is depends on your admins. If they use the "Anthropic recommended" setting, the default is currently Claude Sonnet in chat and in the unified Claude experience, and Claude Opus in Claude Code and Claude Cowork. Admins can also choose a specific model as the default instead, so yours may differ from those.